# Case study: a Claude API workload outgrows its inference scope

A summarization service authenticates through Workload Identity Federation. Its federation rule, the object under which access tokens are minted, has `oauth_scope` set to `workspace:inference`.

**Version one.** The service only calls Claude. That scope covers the inference endpoints in the rule's workspace: Messages (with streaming and token counting), Models, and the OpenAI-compatible chat endpoint. It is meant for workloads that never need to manage Files, Skills or other resources.

**Version two.** The team adds uploads through the Files API, and those requests return HTTP 403. A rule's `oauth_scope` decides which Claude API endpoints its tokens can call, and any request beyond that scope gets this status.

**A fix that fails.** One engineer proposes targeting a service account whose `organization_role` is `admin` in place of `developer`. That would not help. The scope is a ceiling that a minted token never exceeds. The role determines which scopes a rule can grant, and the effective permissions are the intersection of the two.

**The fix that works.** The team moves to `workspace:developer`. It grants every non-administrative Claude API endpoint in the rule's workspace: Messages (streaming and token counting included), Models, Managed Agents and their sessions, Files, and Skills. A workspace API key in the same workspace has matching access.

The ceiling still applies after the change. Even with an `admin` service account, a `workspace:developer` rule yields Claude API access in the rule's workspace only.